`GetAgent` authorizes a pair of read routes on Claude Platform on AWS, the agent itself and the agent's versions:

```text
GET /v1/agents/{id}
GET /v1/agents/{id}/versions
```

The collection route `GET /v1/agents` is outside this IAM action and maps to `ListAgents` instead. Allowing `GetAgent` thus permits reading a specific agent by ID along with its versions. Both actions live in the `aws-external-anthropic` namespace.